Getting the level of firmness right is not enough to spare a business owner from manual editing. If a payment reminder is pitched correctly but doesn't sound like the owner, it ends up being rewritten by hand anyway. That claim is made by invoice-chase, a skill in Anthropic's Small Business plugin, which says that preventing such rewriting is the reason it exists.